# Decision Guide: Is This AI-Made Material Ready for Students?

Claude Academy's "AI Fluency for K-12 Educators" course calls the skill behind this decision Discernment. It means judging what an AI model returned for quality, relevance and bias, then feeding that judgment into a sharper next prompt. The course treats Discernment as required, not optional, and tells teachers to evaluate outputs when accuracy matters.

The four questions below come from the Discernment checklist of Ms. Okafor, the 7th grade science teacher featured in the course.

| Checklist question | If the draft falls short |
|---|---|
| Is the content accurate for the subject area? | Flag the claims that need verifying, or ask for citations. |
| Did it land at the right level for the learners, with key vocabulary or concepts introduced and supported? | Describe the level and the vocabulary support needed in the next prompt. |
| Does it support what students will do with it and where the lesson needs to go? | Restate the student task and the lesson's direction. |
| Would anything land badly with these specific students? | Identify the passage and ask for a change. |

A shortfall on any question becomes input for the next request, which is how judgment moves forward from one round to another.

The teacher makes the final call on readiness. The course's position is that AI speeds up a teacher's work without replacing expertise, and that the teacher is still the decision-maker. Each checklist question depends on something the teacher knows: the subject, the learners, the lesson plan or the particular students in the room.